`requirements-dev.lock` is the file from which contributors to anthropic-sdk-python, the repository of the Anthropic SDK for Python, install dependencies when they use a standard `pip` setup. This route is for people who don't want to install `uv`, the dependency manager that the project uses. They make sure they have the Python version specified in `.python-version`, create a virtual environment however they like, and then run:

```sh
$ pip install -r requirements-dev.lock
```